**Q: Turned off memory in Claude, and now my monthly recap is gone. Bug?**

It isn't a bug. In Claude's legacy memory experience, which a small number of Team and Enterprise organizations still use, turning memory off also hides your monthly recap, so a missing recap is expected after you disable the feature.

The memory toggle that causes this is in Settings > Your Claude, or in Settings > Capabilities in the older Settings layout. You can enable memory again there, as long as an owner hasn't disabled it for the whole organization, because in that case individual users can't turn it back on for themselves.